**Smooth until the first summary, then a 400**

Picture a research assistant that handles dozens of turns on the Claude Messages API without trouble, then hits a 400 error on the request sent just after its history is rebuilt. The app uses threshold compaction (beta automatic summarization at a token threshold) and copies the newest turns, reasoning included, behind the summary. On models with preserved thinking, a likely cause is the prefix check. Claude generated those old thinking blocks against the full history, and they fail the check now that a summary has replaced it. A failed check can return a 400.